**Q: Body is `{"action": {"type": "allow"}}`, target is an existing Claude Tag block entry, result is 400 and no error code. Bug?**

That's expected behavior. The Claude Tag API (beta, Claude Enterprise only) requires three `match` fields whenever an update switches a domain entry's `action`: `ports`, `methods`, and `path_patterns`. All three have to be in the same request as the new `action`. The requirement runs in both directions, block to allow as in your case and allow to block. When they're missing, the response is `400` with no error code, so there's no code to look up. Updates otherwise keep whatever you omit, but this switch is the exception. Add a `match` object with those three fields next to `action` and send the update again.